Farah, a Primary Owner, wants her colleagues to have Claude move files in and out of their connected apps. Her organization already uses an IP allowlist, and she wonders whether that matters.

It does. File transfers with connectors, the beta feature for sending files to connected apps and saving files from them, isn't available to some organizations. They include:

- Organizations that use HIPAA settings, zero data retention, customer-managed encryption keys, Access Transparency, or an IP allowlist
- Organizations whose default workspace keeps data outside the US
- Organizations set up for FERPA, and Claude for Teachers accounts

Farah's IP allowlist puts her organization in the first group, so it can't use file transfers. A narrower restriction covers one direction: sending files isn't available to organizations that allow inference hooks. Administrators on Team and Enterprise plans should compare their setup with this list before planning a rollout.